**Checking whether an MCP feature needs migration**

A maintainer of a Model Context Protocol (MCP) client or server may want to know which features are scheduled for removal and what to do about them. Each feature in that position, marked Deprecated, either describes how to migrate away from it or says that no migration is required. To see all features that carry the Deprecated marker at present, the maintainer consults the MCP deprecated features registry.